**`claudeCode.initialPermissionMode`**

`claudeCode.initialPermissionMode` is the Claude Code VS Code extension setting that picks the permission mode in which new conversations start. It has no default value. The accepted values are `default`, `plan`, `acceptEdits` and `bypassPermissions`. The value `default` has an alias, `manual`, and either one selects **Manual** mode. Choosing `bypassPermissions` works only when `claudeCode.allowDangerouslySkipPermissions` is on, a setting meant only for sandboxes with no internet access. From v2.1.225, workspace values for this setting are ignored.